The chat alert that warns a florist-delivery platform about broken trace export has gone quiet since a developer dropped an old header from the polling script. The script looks for the latest error in the same place as before and finds nothing.

It polls Claude telemetry destinations, the OpenTelemetry endpoints that receive spans from the Claude API. Without `anthropic-beta: telemetry-destinations-2026-08-11`, three health fields sit one level deeper, under `traces`:

| With the beta header | Without it |
| --- | --- |
| `delivery_health.last_error` | `delivery_health.traces.last_error` |
| `delivery_health.last_success_at` | `delivery_health.traces.last_success_at` |
| `delivery_health.last_error_at` | `delivery_health.traces.last_error_at` |

Updating those three paths restores the alert. Requests that still send the header keep getting the old layout. Upgrading the Anthropic SDK or CLI has the same effect as removing the header, because the methods under `beta` in upgraded versions no longer send it.